During a load test of a Claude apps gateway, an operator may see the `client requests are open` warning in a replica's log even though no request queued for an upstream slot. In normal operation, requests beyond the concurrent upstream limit (256 per replica by default) wait inside the gateway. That wait is absent while the warning remains when the test runs with `load_test_mode`.